`IMESSAGE_ALLOW_SMS` is an environment variable of the Claude Code iMessage plugin, with a default of `false`. Enabling it makes the plugin accept inbound SMS and RCS messages in addition to iMessage. It is off by default because SMS sender IDs are spoofable: a forged SMS that appears to come from the user's own number would otherwise bypass access control. The plugin's README says to enable it only if you understand the risk.